**Q: If Claude Security finds two config options that conflict, what kind of fix does it propose first?**

Rejection at load time. The Configuration Interaction Audit, stage 3 of the attack-surface-analysis skill in the Claude Security plugin for Claude Code, puts fixes for an inconsistent option combination in a fixed order of preference. The first choice is to reject the combination when the configuration loads, with a clear error. Second comes fixing the normalization ordering (normalization being the loading step where one option's value can rewrite another's) so that a security option cannot be silently rewritten. The third choice is to make the dependency explicit, so that enabling one option requires the other, with a logged notice.